A research computing engineer is setting up GPU nodes for a protein design team and needs to know what travels to the model and whether the jobs require outbound network access.

The Binder Gauntlet guide, in Anthropic's anthropics/life-sciences repository, lists what a session sends to the model, under the organisation's program terms:

- the user's prompts
- the files Claude opens or writes, including target files, `TOOLS.md` (the file that tells Claude how to call each tool), job scripts, result tables, the report and the validation dossier
- any job output that Claude reads

The design and prediction tools run on the user's own machine or cluster and make no network calls once their weights are in place. On a cluster, the jobs need no egress. The work volume leaves the cluster only as the text and tables that the session reads back.